**Why one mod can wipe another mod's theme**

The backdrop, colors, message style and sound of a Claude Code session all belong to that session's one theme. Any mod can overwrite them or remove them, even when a different mod put them there. Overwriting happens through `$.theme.set`, and removal through `$.theme.clear()`; both need Claude Code v2.1.319 or later. Since clearing reaches other mods' settings, it should be reserved for a user's request, such as running a command that takes the backdrop off.